Priyanka administers the CRM at a regional lender. Her agents sometimes look at a customer's browser live to help with a form, but the case record shows no trace of it afterward. She wants the date, the agent and the length of each session stored on the case.

The customer support co-browsing guide in the partner-built Zoom plugin (GitHub repository anthropics/knowledge-work-plugins) shows how to log a Zoom Cobrowse session to Salesforce. A `logToSalesforce(caseId, sessionData)` function updates the case with four custom fields:

```javascript
async function logToSalesforce(caseId, sessionData) {
  await salesforce.cases.update(caseId, {
    Cobrowse_Session_Date__c: new Date(),
    Cobrowse_PIN__c: sessionData.pin,
    Agent_Id__c: sessionData.agentId,
    Session_Duration__c: sessionData.duration
  });
}
```

The date comes from the moment of the call. The PIN, which is the code a customer shares so the agent can join, comes from `sessionData`, along with the agent ID and the duration.